The office manager at a design studio asks for one change to the spending view in their copy of the email agent demo from `anthropics/claude-agent-sdk-demos`: clicking a category such as travel should make something happen. The buttons are already on screen, but the developer hasn't wired them to anything.

The demo's UI State and Components Specification covers this with the `onAction` prop, which every component (a React view rendered in the chat) receives alongside `state`. An interactive element triggers an action by calling `onAction` with the action name and its parameters. In the TypeScript component:

```typescript
const handleCategoryClick = (category: string) => {
  onAction('filter_by_category', { category });
};
```

Each button then gets `onClick={() => handleCategoryClick(name)}`. A click triggers `filter_by_category` and passes along the clicked category. The component stays focused on presentation, and the action works with the data.